**First time enabling upload checks in Inference hooks. What comes first, the settings page or my server code?**

Server code comes first. File checks (beta) in Claude Enterprise's Inference hooks send a file frame, a verdict request for one file, to your AI security server. Work in this order:

1. Add rules for file frames, and make the server return verdicts for prompts too.
2. Trial the rules.
3. Turn on **Check files** and confirm.
4. If needed, change **Largest file size (MB)** or **File verdict timeout (ms)**, then click **Save changes**.

Skipping step 1 normally lets every file through. The protocol tells servers to answer `allow` to frame types they don't recognize, and that happens under any **Failure handling** setting, including **Block the request**.